A podcast producer records interviews over Zoom and wants an app that pulls the written text of each conversation for show notes, then removes it once the episode is published. The two calls are Zoom's transcript endpoints, which sit under Cloud Recording.

According to the granular scopes reference in the partner-built Zoom plugin, kept in Anthropic's knowledge-work-plugins repository, each call has its own granular OAuth scope, meaning a permission name for that endpoint:

```
cloud_recording:read:meeting_transcript
cloud_recording:delete:meeting_transcript
```

The first is for getting a meeting transcript and the second for deleting a meeting or webinar transcript. Both also appear with an `:admin` suffix, as in `cloud_recording:read:meeting_transcript:admin`. No `:master` variant is listed for either, unlike most Cloud Recording endpoints, so the producer's developer chooses between the base and `:admin` forms.